The puzzle-design assistant at an escape-room studio gets a new prop-catalog tool once brainstorming ends. Its developer resends the saved chat with the longer tool list and receives a 400 error saying "bound to a different conversation."

The app runs on message threads, a Claude API beta (header `message-threads-2026-08-12`) in which `system` and `tools` are set only by the request carrying `"thread": {"type": "create"}`. Starting a new thread was correct. The trouble is the saved history: on a model with preserved thinking, changing `system` or `tools` invalidates the conversation's existing `thinking` and `redacted_thinking` blocks, and sending them can trigger this error.

Remove those blocks from the new create request. Keep them out of any later replay as well, meaning the full resend made after a `thread_not_found` 404. The cost is that the model answers without that earlier reasoning.